**I have a half-finished Cowork task from back when tasks ran on my laptop. Now that new ones go to the cloud, is the old one gone?**

It's still there. Earlier Cowork tasks that ran on your computer stay on that computer so you can finish them. Such a task shows a banner saying it runs only there, so continue it in Claude Desktop. Enterprise plans have one exception: if an admin turns off Cowork for your role or for your organization, these tasks open read-only. If you're on Enterprise and want a transcript, type `/export` in the task before that happens.